One Java module in an escape-room booking system sends ordinary requests to Claude, and a second module is about to try a pre-release capability. The developer plans to paste the first module's import block into the second.

That block needs editing, because the Anthropic Java SDK has two classes called `MessageCreateParams`, and the package decides which one is in play. A regular Messages request builds its parameters with:

```java
import com.anthropic.models.messages.MessageCreateParams;
```

A beta Messages call, made with `client.beta().messages().create(...)`, takes its builder and its response type from the beta package:

```java
import com.anthropic.models.beta.messages.BetaMessage;
import com.anthropic.models.beta.messages.MessageCreateParams;
```

The only visible difference between the two builder imports is the `beta` segment in the path. In the new module, the developer uses the beta pair, adds the feature's header with `.addBeta()`, and stores the result in a `BetaMessage`.